**Backstory: deal and account history for Claude**

Backstory is a plugin listed in the Claude marketplace at claude.com/marketplace/plugins/backstory. Its tagline is "Get answers on every deal," and its purpose is to connect Claude to the history of a team's deals and accounts.

The listing describes that history as every email, meeting, call, and CRM record. A CRM, or customer relationship management system, is where a team logs information about its customers. In the listing's description, CRM records are one of four kinds of material, alongside the emails, meetings, and calls that make up a team's contact with an account.

That breadth is the basis of the listing's main claim. According to the listing, users get answers "based on what actually happened, not just what got logged in your CRM." The wording does not set the CRM aside, since CRM records remain part of the connected history. It says that answers are not limited to what someone entered there.

Three subjects are offered as things to ask Claude about through Backstory:

- pipeline risk
- stakeholder engagement
- next steps

A user might therefore ask Claude which deals in the pipeline are at risk, how engaged the stakeholders on an account are, or what should happen next on a deal. The marketplace page carries an "Add to Claude" link for the plugin.